**User Profiles in the Anthropic PHP SDK**

User Profiles became generally available in the Anthropic PHP SDK in version 0.60.0 (2026-10-20). Version 0.61.0, released the same day, added organization webhook endpoints and user profile enforcement events. Version 1.1.0 (2026-10-21) gave user profiles an enforcement status, enforcement actions and a filter. The webhook event `user_profile.program_status_updated` arrived in version 1.7.0 (2026-11-09), which also accepted it on organization webhook endpoints.